**A named algorithm for exact-word lookup**

Aiko maintains a help assistant for a maker of lab instruments. Her meaning-based retrieval often skips passages that contain the exact error codes that technicians type, so she has started hand-writing rules to catch each code.

An established algorithm covers this need. BM25, short for Best Match 25, is a popular algorithm for lexical search (classic text search for exact terms) in RAG, or retrieval-augmented generation, systems. The Claude Academy course "Building with the Claude API" combines it with semantic search to catch exact term matches that semantic search might miss.

To apply it, Aiko splits her manuals into chunks, adds each chunk to a BM25 store, and searches that store with the technician's question. The BM25 search runs in parallel with her existing semantic search, and the two sets of results are merged.